Whenever the maker of a daily crossword generator issues herself a new GitHub token, she deletes the agent's open session and starts another with the new value. It works, but it means setting the session up again only to change one string.

Claude Managed Agents lets her replace the token on the session that already exists. The mounted repository is a session resource with its own ID, and the Ruby SDK updates it like this:

```ruby
client.beta.sessions.resources.update(
  repo_resource_id,
  session_id: session.id,
  authorization_token: "ghp_your_new_github_token"
)
```

The argument order matters. The first, positional value identifies the resource, not the session. The session's ID follows as the keyword `session_id:`, and the new token goes in `authorization_token:`. The value of `repo_resource_id` comes from `client.beta.sessions.resources.list(session.id)`.